A front-end developer on a customer-support tool wants an empty reply bubble to appear the moment Claude begins answering, before any words have come through. Her teammate's server calls Claude on Vertex AI with response streaming, which sends the reply as a series of events, and two early events give her the signals she needs. MessageStart means that a new message is being sent, so the server can tell her interface to open the bubble at that point. ContentBlockStart marks the start of a new block within the message. A block can contain text, tool use, or other content, so her code should not assume that each new block is text. The words themselves come afterwards in ContentBlockDelta events. In the Python SDK, these events are available by passing `stream=True` to `client.messages.create`.